Instruction files age: some lines were written for older models, some point to files or commands that don't exist, and some files disagree with others. Claude Code can find these problems for you and return a report listing its findings along with proposed edits, without modifying anything unless you then ask Claude to apply the changes. To get that report, run `/doctor prompt-audit` inside a session on Claude Code v2.1.283 or later.